After three rounds of prompt edits on a Claude-powered travel planner, a developer wants to see how far the current prompt has drifted from the original. The eval report offers no such overall comparison.

In evals built with `/claude-api build-eval`, the cumulative diff versus baseline depends on before/after snapshot pairs. For each edited file, the non-baseline variant directory (the folder for one changed version of the app) should hold two copies, named `<name>.before.<ext>` and `<name>.<ext>`. If the developer edited a file called `planner_prompt.txt` in the third round, the directory contains:

```
v3/
  planner_prompt.before.txt
  planner_prompt.txt
```

Every edited file gets its own pair, so a round that touched two files leaves four snapshots. When the pairs are missing, the report builder has no cumulative diff against the baseline. The `baseline` directory itself needs no snapshots.